**Which Java artifacts does the license change apply to?**

Our build pulls in more than one artifact from the Claude Java SDK. With the move to API version `2026-10-21` the license changes, apparently. Is it just some of them? I'd like to know how many entries in my dependency license list to edit.

**Answer:** It applies to all of them. For Java, the change from the MIT License to the Apache License, Version 2.0 covers every `com.anthropic` artifact, starting with the first SDK version that uses API version `2026-10-21`. Update the entry for each `com.anthropic` artifact you upgrade. Earlier versions remain under MIT, and the new license doesn't require any code changes.